The office manager of a small dermatology practice wants to join Curative's insurance network and wonders what happens after she submits the form on its website, and where the offered payment figures come from.

As Anthropic's November 10, 2026 article explains, Curative's contracting agent, Gwen, researches the practice and replies with proposed rates. Those rates rest on two inputs: a claims data set that Curative purchased, and the price-transparency files that payers are now required to publish. Gwen shows providers this market rate data to help with negotiations.

Her inquiry counts as an inbound lead. Outbound deals, where Gwen makes the first contact, take more persistence because practices are busy. Some providers reply only after the fourteenth email and the ninth fax.